**We're about to double the number of comments in each Claude moderation request. Does anything in the API call itself need revisiting?**

Check `max_tokens`. When you moderate messages in batches, with many comments in one prompt, you might need to increase this parameter of the Claude API call to accommodate longer responses. The JSON reply carries an ID, categories and an explanation for each flagged message, so more comments can mean more output.

For reference, Anthropic's Python examples on `claude-haiku-4-5-20251001` set `max_tokens=200` for one message and `max_tokens=2048` for a batch. The value can't grow without limit, as each model has a maximum number of tokens it can output, so confirm that figure for the model you've chosen. Watch quality too, because larger batches can lower costs but might make results slightly worse.